Noor owns a small bakery and notices a pair of letters at the top of every report, next to the title. She asks where they come from and whether they will look different on the next page. In Anthropic's Small Business plugin, that element is the `.brand-mark`, part of the header defined in the artifact style guide. It is a two-letter monogram whose initials are drawn from the business name. The guide's example uses RM for Ridgeline Mechanical:

```html
<div class="brand-mark">RM</div>
```

The letters are set in `--font-display`, the typeface used for titles and section headers. Their color is `--accent`, the primary accent, on a background of `--accent-soft`, the accent tint. The mark has the same shape on every page, so Noor's monogram keeps its form whether she opens a checklist or a dashboard.